**Can someone just give me a prompt that gets a full campaign's copy out of Claude Cowork?**

This is the one Claude Academy recommends for on-brand content:

```
Draft the content set for this campaign: a blog post, landing page copy, a three-email sequence, and ad copy in three lengths. Hold our voice and the approved messaging exactly, and note anywhere the brief was thin so I know what to fill.
```

Before running it, point Claude at a working folder containing the campaign brief, the brand guidelines and two or three best-performing past pieces. The prompt requests every asset at once, makes your voice and messaging non-negotiable, and asks for a list of gaps in the brief. It works with or without the Marketing plugin.